**Q: When Auto mode blocks a command in the Code tab, that's final, right? There's no way for me to say it's fine?**

There is a way on third-party deployments of Claude Desktop. Version 19.39161.1, released December 17, 2026, added a permission prompt in the Code tab that appears when Auto mode blocks a command. The person working in the session can use that prompt to allow the command.

One exception applies: scheduled runs don't ask. You get the chance to approve a blocked command in a regular Code tab session, but a scheduled run will not show the prompt, so don't plan scheduled work around someone approving it that way.